Child processes, such as a script built on a Claude API SDK, can inherit the `ant` CLI's login through `ANTHROPIC_AUTH_TOKEN`. Two details decide whether that works. The printed assignments lack `export`, so the shell must auto-export them with `set -a`. A leftover `ANTHROPIC_API_KEY` also beats the token, so it has to be unset before the `eval`. The .env-format lines, which include `ANTHROPIC_BASE_URL` for profiles that have a base URL, come from `ant auth print-credentials --env`:

```sh
set -a; eval "$(ant auth print-credentials --env)"; set +a
```